**Q: We finished a small agentic coding pilot and I want to roll it out further. What will leadership most likely ask first?**

Expect the question of return on investment (ROI). Anthropic's guide "Scaling agentic coding across your organization" says in its chapter on measuring ROI that, for most engineering leaders, "how do we measure ROI?" remains the top question to answer when driving wider adoption of agentic coding. The same chapter sets a bar for the pilot itself: pilots only matter if they drive value and highlight the art of the possible. By the guide's account, then, a pilot has two jobs, delivering value and showing what can be done, and wider adoption depends on being able to measure the return.